The manager of a dental clinic has added a question to the sign-up form asking new patients where they first learned of the practice. Many write "a friend" or "a podcast," and he wants to set next quarter's advertising budget by those counts. Anthropic's Marketing plugin has a skill, performance-report, that calls this self-reported attribution: asking customers "how did you hear about us?" Attribution means deciding which marketing touchpoints get credit for a conversion. According to the skill, self-reported answers provide useful qualitative color but are unreliable as quantitative data. For the manager, that means reading the replies as context for his marketing report and not treating their totals as a dependable measure of what each channel contributed.